**To cut down on jobs, I pool everyone's requests into a single Message Batch. Does adopting user profiles change that design?**

It does. With Claude's Message Batches, the `anthropic-user-profile-id` header that you send with a batch applies to every request inside it. A pooled batch sent with one customer's `uprof_` ID would label the other customers' requests with that same user profile.

Group the work by end customer before you submit. If you have pending requests for three customers, build three batches, and send each with the ID of the customer whose requests it holds. Read each ID from your own customer record.